**No SDK, raw HTTP client. Which parameter and field names do I need to page through uploads on the Claude Files API?**

Three of them: two that you send and one that you read.

- `limit` is a request parameter that caps how many files one response holds. It defaults to 20 and goes no higher than 1,000.
- `next_page` is a field in the response. It carries the cursor that marks where the listing continues.
- `page` is the request parameter that receives that cursor.

Make the first list request, read `next_page` from the response, and pass its value back as `page` to fetch the following page. Files come back newest first. Neither `page` nor `limit` can be used on a request that looks up specific files through `ids[]`.